So that an advisor model can fit its guidance to an output limit, the Claude API server adds a block to the advisor's prompt about the tokens that remain. This applies to the beta advisor tool, in which a faster executor model consults a more capable advisor for planning. The server emits this remaining-tokens budget block itself, and what prompts it is the optional `max_tokens` field on the tool definition:

```json
{"type": "advisor_20260301", "name": "advisor", "model": "claude-opus-4-8", "max_tokens": 1500}
```